# Decision guide: brokered sign-in across a mixed fleet

Claude Desktop on 3P can hand a Microsoft Entra ID sign-in to the OS identity broker, the operating system's built-in Microsoft sign-in component, rather than using a browser or device code. These questions help decide where to use it.

**Do your Conditional Access policies depend on the device?** That is the case brokered sign-in is meant for, since it lets the app satisfy device-based policies.

**Which operating systems do you deploy to?** Windows and macOS support the broker. Linux has none, so a Linux user cannot complete a brokered sign-in.

**What happens on a device without a broker?** On Linux, or on a Windows or macOS machine where the broker is unavailable, the outcome depends on the feature:

| Feature | Behavior when no broker is available |
| - | - |
| Inference sign-in (Foundry, gateway, Amazon Bedrock, Workforce Identity) | By default, an error that names the browser flow as the alternative, with no switch to a browser or device code |
| Managed MCP server | Falls back to the system browser |
| Local Microsoft 365 connector | Falls back to the system browser |

For Linux users, setting an inference flow to `broker` therefore produces an error by default.

**Should the Microsoft 365 connector be allowed to open a browser?** The local connector performs its own Entra sign-in through the broker. If you prefer a failed sign-in to a browser fallback, set `microsoftAuthBroker` to `required`. That setting needs Claude Desktop 1.49585.0 or later, and it concerns the local Microsoft 365 connector's sign-in.